**One attachment, two requests (Inference hooks)**

Seeing the same document arrive twice at an AI security server is expected. A single attachment in a chat or project can trigger two unlinked requests, and a repeat upload triggers a new one. Each has a distinct `request_id` and needs its own allow or deny, so tallying requests doesn't tell you how many files were uploaded. Deciding purely from what each request holds keeps the answers identical for identical files. These requests are file frames, part of the beta file checks in Inference hooks for Claude Enterprise.